An engineer who has inherited a Zoom Contact Center integration needs two things: where to find the configuration values, and help with an Android problem. Both are in the `contact-center/` skill folder of the partner-built Zoom plugin, in the anthropics/knowledge-work-plugins repository.

The folder's top level holds `SKILL.md` and `RUNBOOK.md`, plus folders for concepts, scenarios, references and troubleshooting. The references cover versioning and compatibility, samples validation, and environment variables. `references/environment-variables.md` gives standardized `.env` keys and where to find each value, and `troubleshooting/common-drift-and-breaks.md` covers common drift and breaks.

The `android/`, `ios/` and `web/` subfolders each have their own `SKILL.md`, lifecycle concepts, examples, a reference map and common-issues troubleshooting. For the Android problem, the files are `android/troubleshooting/common-issues.md` and `android/concepts/sdk-lifecycle.md`.